Direct application to Anthropic changes how a platform onboards customers to Enterprise Frontier Safeguards (EFS). It applies when Anthropic has told the platform that its customers apply directly. Such a platform needs neither the eligibility list nor the matching script. The flow for customers who apply to Anthropic takes the place of three standard steps: checking eligibility, creating and marking the user profile, and waiting for approval.